**Worked example: from request to workbook to memo with Claude**

This walkthrough follows Claude Academy's MediTech Solutions example, a $75M growth equity stake in a healthcare SaaS company.

**What was requested.** The prompt asked Claude for an Excel model with base, upside and downside scenarios, a sensitivity analysis on growth and exit multiple, a risk assessment focused on customer concentration, and a comps table of comparable public companies. It also specified formatting: working formulas, frozen panes, conditional formatting and an intentional color scheme.

**What came back.** Claude returned a multi-sheet model that matched the firm's investment committee (IC) template, and the requests map onto its sheets. The scenarios and sensitivity work appeared on Scenario Analysis, which held three scenarios and a sensitivity table of internal rate of return (IRR) across 25 combinations. The risks appeared on Risk Assessment, which mapped seven of them. The comps table appeared on Comps & Valuation. Financial Model carried the 5-year projections, and Executive Summary gathered the deal parameters and returns.

The formatting request was met with functional formulas and the private equity color standard: blue marked inputs, black marked calculations, and green marked cross-sheet references.

**The next step.** To get a written recommendation, the user continues the same conversation, naming the firm's template and the sections wanted:

```text
Take the key insights from this model and create an investment memo.
Use our standard IC template. Structure it with these sections: Deal
Overview, Investment Thesis, Returns Summary, Key Risks, Recommendation.
```

Claude converts the model's figures and analysis into a narrative memo that explains the returns, the risks and the reasons the deal makes sense.